For a cloud-hosted agent to play Minecraft in Anthropic's Agent Battle workshop, the participant's machine needs a game server, a bot for the agent to control and a client for the event relay. The `anthropics/cwc-workshops` repository keeps these three pieces together: the Minecraft server, the mineflayer bot and the relay client all sit in the `bot/` directory under `agent-battle/`.